A `mount_path` in Claude Managed Agents (beta) can include directories that do not yet exist, because parent directories are created automatically when the file is mounted in the sandbox. This Python resource list uses a nested path:

```python
resources = [
    {"type": "file", "file_id": "file_ghi789", "mount_path": "/src/main.py"},
]
```

The `src` directory needs no setup step. Since mount paths are rooted under the uploads directory, the file lands at `/mnt/session/uploads/src/main.py`.